**If I narrow `scopes` in my `gcp_access_token` entry, that caps what sessions can do in Google Cloud through the self-hosted Agent Proxy. Correct?**

Don't count on it for that. In the secrets file of Claude Code's self-hosted Agent Proxy, the `scopes` field of a `gcp_access_token` entry restricts which scopes a request is allowed to ask for:

```yaml
gcp-access:
  identity: gcp_access_token
  allowed_hosts: [storage.googleapis.com, bigquery.googleapis.com]
  scopes: [https://www.googleapis.com/auth/cloud-platform]
```

The control to rely on for what a token can do is the set of roles held by the proxy's Google Cloud identity, since the proxy creates the token as that identity. Grant it only what the sessions' calls need.